An interface that renders reasoning text live will have nothing to show for a while on two models. While Claude Sonnet 5.6 (`claude-sonnet-5-6`) or Claude Opus 5.6 (`claude-opus-5-6`) is still reasoning, a Messages API stream carries no summary text, and whatever `thinking_delta` events arrive in that period are empty. The pause is expected. The text that ends it, delivered after the reasoning finishes, is the thinking summary requested with `display: "summarized"`.